**The GitHub example for Claude Managed Agents uses `claude-opus-5-6`. Is it Opus only, or can I pick something else?**

It isn't limited to Opus. GitHub access in Claude Managed Agents (beta) supports these 20 models:

- Fable: `claude-fable-5-2`, `claude-fable-5-1`, `claude-fable-5`
- Mythos: `claude-mythos-5-2`, `claude-mythos-5-1`, `claude-mythos-5`, `claude-mythos-preview`
- Opus: `claude-opus-5-6`, `claude-opus-5-5`, `claude-opus-5`, `claude-opus-4-8`, `claude-opus-4-7`, `claude-opus-4-6`, `claude-opus-4-5-20251101`
- Sonnet: `claude-sonnet-5-6`, `claude-sonnet-5-5`, `claude-sonnet-5`, `claude-sonnet-4-6`
- Haiku: `claude-haiku-5-5`, `claude-haiku-4-5-20251001`

Choose one by setting `model` when you create the agent, for example `model="claude-sonnet-5-6"` in the Python call `client.beta.agents.create`. Two of the IDs, `claude-opus-4-5-20251101` and `claude-haiku-4-5-20251001`, include a date suffix.